**IPv4 is locked down, yet the sandbox complains about an IPv6 address**

*Our policies block outbound IPv4, and I assumed that was all that mattered. A self-hosted Claude Managed Agents sandbox on our Kubernetes cluster still won't start, citing `2606:4700:4700::1111`. Why?*

Blocking IPv4 alone isn't enough. When `egress.mode` (the `cma-values.yaml` setting for what sandboxes can reach) is `closed` or `gateway`, a sandbox tests for internet access at startup using two addresses: `1.1.1.1` for IPv4 and `2606:4700:4700::1111` for IPv6. It tries each on TCP ports 53, 80, and 443. A successful connection fails the check, and the sandbox doesn't start.

Your pod reached the IPv6 address, so confirm that the network plugin enforces policies for IPv6 as well. It must enforce them for the IP version of each tested address.